**Can I reconnect or switch off an MCP server in a Claude Code background session without attaching to it?**

Yes, send the command from the peek panel. The `/mcp` settings list is an interactive dialog, and a background session refuses to open it while no terminal is attached. The subcommands that name a server let you manage it without that panel:

```text
/mcp reconnect <server>
/mcp enable <server>
/mcp disable <server>
```

Replace `<server>` with the name of the MCP server. For the full settings list or the authentication actions in the MCP server menu, attach to the session from agent view and run the command there.